**Q: I use Claude Code on a remote server over SSH. How do I sign in to an MCP server from the command line?**

Use `claude mcp login`. Claude Code 2.1.186 (June 22, 2026) added `claude mcp login <name>` and `claude mcp logout <name>`, which handle authentication for MCP (Model Context Protocol) servers from the CLI without opening the interactive `/mcp` menu. The release included `--no-browser` stdin redirect support for completing the login over SSH, which fits your setup.

```bash
claude mcp login <name> --no-browser
claude mcp logout <name>
```

Replace `<name>` with the name of your configured server. The first command signs in without a browser on the remote machine, and the second signs out.